**Is there a real before-and-after case where one comment got a different moderation verdict from Claude just because the prompt changed?**

Yes. Anthropic ran "It is a great time to invest in gold!" through two Python moderation functions, both calling `claude-haiku-4-5-20251001` on the Claude API. With `moderate_message`, whose prompt lists only category names, the comment passed. With `moderate_message_with_definitions`, whose prompt pairs every name with a definition, the same comment triggers a violation.

The deciding text is the definition of `Specialized Advice`, which says which kinds of financial advice are prohibited:

```
Content that contains financial, medical, or legal advice.
Financial advice includes guidance on investments, stocks, bonds, or any financial planning.
```

Model and comment were identical across the two runs.